**Cognito Forms in the Claude Marketplace**

Cognito Forms appears among the plugins in the Claude marketplace, at claude.com/marketplace/plugins/cognito-forms. Its tagline reads "Create forms, analyze submissions, and download files", and its stated purpose is to let people create forms and manage the data those forms collect without leaving Claude.

The listing describes the work in two stages. The first is building: a user describes the form they need, and the listing says it can be built instantly. The second stage begins once people start filling the form out. As responses come in, the user can query submissions, pull files and documents, and make changes to entries.

Three situations are offered by the listing as examples of when the plugin is used, and each falls under one of the activities in the tagline:

- Setting up a new intake form is a case of creating a form.
- Checking on pending applications is a case of looking into submissions.
- Retrieving a signed document is a case of getting a file or document out of the collected data.

Taken in order, these examples run from a form that does not exist yet, through responses that are still pending, to a document that has already been signed. For all of them, the Cognito Forms listing makes the same claim: "your form data is right there when you need it."